`distinct_session_skill_used_count` appears in each Office product entry (`excel`, `outlook`, `powerpoint`, `word`) under `office_metrics` in the Claude API's Get Skill Usage response (`GET /v1/organizations/analytics/skills`, for Claude Enterprise organizations, `read:analytics` scope required). Its value is the number of distinct Office Agent sessions in which the skill was used. In date-range mode, which a request enters with `starting_date` and `ending_date`, the figure is approximate, with typical error under 2%. It is null on aggregated rows where a distinct count cannot be computed.

```json
"excel": {
  "distinct_session_skill_used_count": 0
}
```